# Troubleshooting a Reserve Review Across Claude, Claude for Excel and Claude for Word

**Claude for Excel doesn't know about the flags from my review.**
The Claude for Excel add-in starts its own conversation, separate from the Claude conversation where the review ran. Return to that conversation, request a one-paragraph brief containing the sheet references and formula flags, and paste the paragraph into the Excel sidebar while the workbook is open.

**Do I need a second brief when I move to Claude for Word?**
No. The Excel-to-Word step works differently, because the Claude for Excel conversation carries over. On opening the filing memo, Claude for Word knows the formulas you fixed and the movements that need narrative. Skip the recap of the reserve walk (the quarter's reserve movement) and ask for the reserve adequacy section and the methodology disclosure.

**Claude isn't pulling from our organization's NAIC server.**
A remote MCP (Model Context Protocol) server that your organization runs becomes available through three actions, so check each one:
1. An Owner added it, once, under Organization settings > Connectors, using Add > Custom > Web and the server URL.
2. You connected it from your own connectors.
3. You turned it on from the + menu in the conversation.

**Claude flagged a cell and I want to see it before accepting a fix.**
Click the sheet reference in the Claude for Excel sidebar. Selecting a reference such as `Triangles!K47` makes Excel jump to that cell. Read its formula and compare it with the pattern of the surrounding cells before you agree to any change.